**`group_by[]` on List User Activity**

`group_by[]` supports one dimension on the beta Claude API endpoint `GET /v1/organizations/analytics/users` (Claude Enterprise, `read:analytics` scope): `rbac_group_id`. Rows are already per member, so this grouping aggregates them per RBAC (role-based access control) group. An unsupported dimension returns 400. A user is attributed to every group they held at any point during each covered UTC day, so grouped rows are not an exclusive partition and can sum above org-level totals.

```http
GET /v1/organizations/analytics/users?date=2026-03-02&group_by[]=rbac_group_id
```